SEP-985, a Model Context Protocol (MCP) proposal from 2025-07-16, justified its well-known-URL option for metadata discovery by pointing to large-scale, dynamic, multi-tenant environments. Many of these run a centralized authentication service apart from the backend resource servers, so injecting WWW-Authenticate headers from the backends is non-trivial. SEP-985 argued that relying on the header alone would create significant communication overhead between components, particularly with hundreds or thousands of MCP instances being created and destroyed dynamically. The proposal is Final and historical; current rules are in the MCP specification.